# Reference: sensitive mods API calls in Claude Code

A Claude Code mod is a plugin that runs code inside Claude Code, and `claude plugin validate` prints the mods API methods it uses on `calls:` lines. The methods that deserve an administrator's attention are grouped here by what they touch.

**Files, programs, and the network**

- `$.fs.read` and `$.fs.write` reach any file the user could read or write.
- `$.process.run`, `$.process.spawn`, and `$.process.open` launch programs under the user's identity. When a mod calls `$.process.open`, expect `$.process.spawn` on the `calls:` line as well.
- `$.http.fetch` sends network requests.

**Environment and settings**

- `$.env.get` and `$.settings.read` read environment variables and settings, and API keys may be among those values. The variables read are named on an `env reads:` line.
- `$.env.set` changes the environment for Claude Code and for any command or MCP server it starts from then on, which can alter what those programs run. The variables written are named on an `env writes:` line.

**Tools, subagents, and models**

- `$.mcp.call` invokes a tool on a connected MCP server, and no permission prompt appears.
- `$.agent.spawn` runs the `Agent` tool to start a subagent.
- `$.model.complete` makes model calls on the user's plan or API key.

**Text that Claude reads**

- `$.prompt.submit` submits a prompt, which the mod can send as though the user had written it.
- `$.session.send` delivers a message to the Claude of a different session, subagent, or teammate.

A mod whose line shows both `$.env.get` and `$.http.fetch` can read environment variables and also make network requests, so compare its `env reads:` names with what the mod claims to need.